With `/claude-api build-eval`, a Claude API project that lacks an eval gets one. An eval tests whether answer quality holds, and a latency change cannot be called a win until the eval shows that quality held and a measurement shows that the wait fell. The subcommand is not a prerequisite for everything, though. The latency profile of where time goes, the list of options and the proposed diffs can all be prepared while the project still has no eval.